An engineer integrating a back-office assistant for a pharmacy chain's gift aisle is asked two things: where the company's standing price rules should live, and how staff will learn why an item cannot go lower.

The pricing-promotions skill of the merchant agent in Anthropic's anthropics/commerce-agents repository says that standing repricing rules and price bands belong to the host's configuration. The host is the deployment running the agent, and its rules reach Claude as the range and caps that pricing context, the output of `get_pricing_context`, returns. For the second question there is the `min_price_basis` field, which says whether the floor, the lowest allowed price, is the item's cost or a store rule. When a floor decides the answer, the skill tells Claude to say which of the two it is, so staff know whether cost or policy stopped the cut.